**Q: I've just been handed our Claude admin work and asked to automate account creation. Is there anything I need in place first, or can I jump straight in?**

Two things come first. Single sign-on (SSO) has to be set up already, which includes verifying your domain and configuring SSO with your Identity Provider (IdP). Both automated modes, Just-in-time (JIT) provisioning, which creates accounts at first login, and SCIM directory sync, which creates and removes them from IdP assignments, are configured after that SSO work is finished.

You also need the right role. In a Claude organization the person setting up provisioning must be an Owner, and in a Claude Console organization that person must be an Admin. JIT is available for Team, Enterprise and Console organizations, while SCIM is not available for Team plans.